**Quick way to tell whether my eval even measures the feature I'm tuning?**

Turn the feature off and run the eval again. Suppose you are hill-climbing a Claude-powered agent (editing it and re-running a fixed eval round after round) and the mechanism you want to improve is its memory store. Disable the store, re-run, and compare the result with the baseline. If the score barely drops, the eval isn't measuring that mechanism, and no amount of tuning will show up in the number. Do this test while you are still choosing which eval or slice to climb on, and prefer one where the mechanism actually drives the score.